Lena builds an internal help-desk assistant in Kotlin and has been treating Claude's reply as one string. Sometimes the reply mixes a sentence with a request to look something up, and her code loses one or the other.

A response's `content()` is a list of blocks, and the Kotlin MCP (Model Context Protocol) client tutorial sorts them by type on each pass of its loop:

```kotlin
val toolUses = mutableListOf<ToolUseBlock>()
response.content().forEach { block ->
    when {
        block.isText() -> finalText.add(block.text().get().text())
        block.isToolUse() -> toolUses.add(block.toolUse().get())
    }
}

if (toolUses.isEmpty()) return finalText.joinToString("\n")
```

Text goes into `finalText`, a mutable list of strings. Tool requests are collected as `ToolUseBlock` objects for execution. An empty `toolUses` list means Claude has finished, so `processQuery` returns the gathered text joined by newlines. The client uses protocol version 2025-11-25 (latest stable Kotlin SDK) and cannot connect to servers accepting only 2026-07-28.